**If I drop API keys for short-lived tokens on the Claude API, do I have to write the token exchange and renewal code myself? Our identity provider is Okta.**

No, the SDK handles token exchange and refresh automatically. The feature is Workload Identity Federation, launched on May 4, 2026. Workloads authenticate to the Claude API with short-lived OIDC (OpenID Connect) tokens from your own identity provider instead of long-lived static API keys. Your part is configuring issuers and federation rules in the Claude Console. Okta was among the providers named at launch, along with AWS IAM, Google Cloud, GitHub Actions, Kubernetes, Microsoft Entra ID, SPIFFE, and more.